**Comparison: lookup and verify in the Middesk plugin for Claude**

The Middesk plugin for Claude ships with two components, lookup and verify, alongside a Middesk connector. The connector links to mcp.middesk.com, the address of the MCP (Model Context Protocol) server that Middesk hosts. The two components do different jobs, as the plugin's marketplace listing describes them.

| | lookup | verify |
|---|---|---|
| Purpose | Finds businesses in the user's Middesk account and reports on them | Runs a Middesk verification end to end |
| First step | Searches by name, tag, or external ID | Works out which checks the decision calls for |
| Handling of the business | Finds the one the user means | Creates the business or finds it |
| Orders | Not part of its description | Places them in the right sequence |
| Output | Full detail, including status, addresses, formation and review | A report of the verification result |

The clearest difference is what each component starts from. With lookup, the starting point is an identifier for a business in the account, and the work consists of searching and reporting. With verify, the starting point is a decision, because that decision determines the checks to run.

A second difference concerns action. Both components can find a business, but only the description of verify mentions creating one and placing orders. A request to see a business's addresses or status matches lookup, while a request to carry out a verification from start to finish matches verify.